**Decision guide: web tools and approvals in the Managed Agents toolset (Rust SDK)**

The agent toolset is a group of tools, including web fetch and web search, that a Managed Agents agent can be given. Managed Agents is in beta, and the Anthropic Rust SDK represents the toolset as `BetaManagedAgentsAgentToolset20260401Params`. Settings for the whole toolset go in `.default_config(...)`, and settings for a single tool go in `.add_config(...)`. Two questions decide most of the configuration.

**Does the job need the web?** If it does not, switch both web tools off. Web fetch and web search should be enabled only for work that requires the web. Each has its own config type, so disabling both takes two calls:

```rust
use anthropic::types::beta::agents::{
    BetaManagedAgentsAgentToolset20260401Params,
    BetaManagedAgentsAgentToolsetDefaultConfigParams, BetaManagedAgentsPermissionPolicy,
    BetaManagedAgentsWebFetchToolConfigParams, BetaManagedAgentsWebSearchToolConfigParams,
};

let toolset = BetaManagedAgentsAgentToolset20260401Params::new()
    .default_config(
        BetaManagedAgentsAgentToolsetDefaultConfigParams::new()
            .permission_policy(BetaManagedAgentsPermissionPolicy::auto()),
    )
    .add_config(BetaManagedAgentsWebFetchToolConfigParams::new().enabled(false))
    .add_config(BetaManagedAgentsWebSearchToolConfigParams::new().enabled(false));
```

**Can the application answer approval requests?** The code above makes `auto` the toolset's default permission policy. With `auto`, a tool call may stop and wait for the developer's approval. The application gives that answer from the loop in which it streams session events, so choosing `auto` means writing that handling as well.

Once both choices are made, the finished value is attached to the agent by calling `.add_tool(toolset)` on `AgentCreateParams`.